When a lookup comes back "not found", a footwear brand's reporting job retries instantly, then records a clean security result for that organization. Both steps are wrong.

A 404 `not_found_error` from the Compliance API's `GET /v1/compliance/organizations/{organization_id}/security_posture` should not be retried at once, and it does not show that nothing failed. The ID may be the cause: not a UUID; a nonexistent, deleted or parent organization; one under another parent; or one that a single-organization key does not cover. Availability may be the cause instead: the organization is not on Claude Enterprise, Security posture is not available to it (as with a Claude Console organization), the Security posture page is turned off, the endpoint does not serve it, or the availability check failed, in which case a later request can succeed.

Every cause shares one body with a nonexistent path, so record the organization as unread.